**Briefing: What Editing an `anthropic_beta_environment` Does and Does Not Change**

Teams that maintain cloud environments with the Anthropic Terraform provider should know that deleting a line from an `anthropic_beta_environment` resource often leaves the setting as it was.

**Network policy.** The attribute `config.cloud.networking` holds the network configuration policy, whose types are `limited` and `unrestricted`, the second having no nested attributes. If an update omits `networking`, the existing value is preserved.

**Reachable domains.** Under `limited`, the string list `allowed_hosts` specifies which domains the container can reach. Taking it out of the configuration leaves the list at its current value.

**MCP access.** Also under `limited`, `allow_mcp_servers` lets the environment reach MCP server endpoints configured on the agent, beyond what `allowed_hosts` lists. Although its default is `false`, removal does not restore that default. The current value stays.

**Packages.** The attribute `config.cloud.packages` lists what to install for each of `apt`, `cargo`, `gem`, `go`, `npm` and `pip`, and has an optional `type` whose one value is "packages". Leaving `packages` out of an update preserves the existing value. With `limited` networking, packages require `networking.allow_package_managers` to be `true`.

**Beta header values.** The `betas` list supplies values for the `anthropic-beta` header, added to `managed-agents-2026-04-01`, which is always sent, and to the provider's own `betas`. A change to this list alone updates the resource in place. Should the API stop accepting one of the values, correct the list and run:

```shell
terraform apply -refresh=false
```